**Choosing a push pattern for an MCP event source**

The kind of upstream decides how a Model Context Protocol (MCP) server feeds push subscribers. SEP-3415 (Events Extension, 2026-10-05) covers two cases in its non-normative SDK guidance. An API that can only be polled, such as Gmail's history endpoint, is simplest to wrap by letting the SDK loop over the check function per subscription and stream the results; this default is called poll-driven push. Webhooks, WebSocket listeners and change streams already push data, so the server can forward it in real time to push and webhook subscribers without an SDK polling loop. That pattern is direct emit, done with `server.emit()`.